# Questions about dispatching work from Claude Code agent view

Agent view is the research-preview screen opened with `claude agents`. Its bottom input starts background sessions, which are Claude Code conversations that run without an attached terminal.

**What is the minimum needed to start a session?**
A prompt and `Enter`. You can paste an image into the prompt when a screenshot or diagram explains the task.

**Where did the row's name come from?**
A Haiku-class model writes a short label based on the prompt. `Ctrl+R` replaces it with your own.

**My stack trace turned into `[Pasted text #N]`. Was it truncated?**
No. Pastes of more than three lines or more than 800 characters collapse to that placeholder, and the full text is sent on dispatch. Pasting the identical text again expands it for review or editing.

**Why did my `review` subagent run when I never asked for it?**
A first word that matches a custom subagent's name makes that subagent the session's main agent. With a subagent named `review`, the first prompt below dispatches it and the second does not:

```text
review the retry logic
Please review the retry logic
```

To choose a subagent deliberately, mention `@review` anywhere in the prompt.

**I typed `@api` for a repository and got a subagent. Why?**
`@<repo>` runs the session in that repository, but a subagent takes precedence when the same `@name` matches both it and a sibling repository.

**Can I run a plain shell command?**
Yes. Start the input with `!`, as in `! npm test`. The command runs as a background job and no Claude session starts. The job has its own row, which you can attach to, watch and detach from.